A log-analysis agent calls a tool that returns enormous output. In the monitoring view, the tool's result stops short, and the long request beside it seems to have no system prompt. The engineer suspects a bug in her code.

What she sees is the content limit of Claude API OpenTelemetry tracing at work. With Full content, a span (one step of a trace) holds up to 0.75 MB by default. Past the limit, the Anthropic SDK or the Claude API shortens the content and sets `anthropic.content.truncated` to `true`, so that attribute confirms the cause.

The two span kinds lose different ends. A request span gives up the system prompt and the earliest messages first. A tool span drops blocks from the end of its result. If her observability platform accepts larger payloads, she can raise or remove the limit.